# Retrieval augmented generation in Claude projects

A project in Claude holds uploaded files and information, called project knowledge, that Claude draws on when answering questions. Retrieval augmented generation, or RAG, is the technology that lets a project store and access significantly more of that knowledge than it otherwise could. RAG for projects is available on the paid plans: Pro, Max, Ultra, Team, and Enterprise.

## The earlier limit

Project capacity was previously set by the context window, the amount of content Claude can hold at one time. A project that reached this threshold could not accept any more content. RAG removes that stopping point. Users can keep adding knowledge beyond the context window limit, the project keeps its full functionality, and capacity grows by up to 10x.

## The mechanism

The extra room comes from changing how the knowledge is read. With RAG enabled, Claude does not load all of the project's content into memory at once. It uses a project knowledge search tool, which searches the uploaded documents and retrieves only the information most relevant to the question being asked. If a project holds many product manuals and someone asks about one setting, Claude searches for and retrieves the relevant material instead of loading every manual.

## Effect on answers

Larger capacity does not cost response quality. Accuracy under RAG stays consistent with in-context processing, the mode in which the project knowledge fits within the context window and is handled there. Retrieval is also optimized for speed, so response times stay quick as more files and information are added to the project.